Jun would rather not edit JSON by hand. A colleague told him that Claude Code has a menu entry for how long forwarded dialogs wait for an answer, but when Jun opens `/config` on his work laptop he can't find it.

The entry is called **Dialog expiry**. It corresponds to the `dialogExpiry` setting, the deadline for dialogs that Claude Code forwards to a remote client, and choosing a value there writes the key to his user settings in `~/.claude/settings.json`.

There are two things for Jun to check. The row requires Claude Code v2.1.232 or later, even though the setting itself works from v2.1.224. Claude Code also hides the row while managed settings, the ones an organization deploys, or the `--settings` flag set the key.